The p99 option in the `/claude-api latency-optimize` workflow targets the slowest 1 in 100 requests of a Claude application, and it comes with a sample-size warning. A reliable p99 requires many tasks. When a developer chooses p99 and only a few dozen tasks are available, the workflow keeps that choice but says openly that the resulting figure is just a hint.